A technical writer who maintains a Claude Code plugin has three small questions one morning. Did the command for splitting off a session change its name? Can he copy an answer from further back? How does he catch a broken header in a skill file before publishing?

Claude Code 2.1.77 answers each. It renamed `/fork` to `/branch`, and `/fork` still works as an alias. `/copy` gained an optional index, so `/copy N` copies the Nth-latest assistant response:

```
/copy 2
```

The release also improved this command:

```bash
claude plugin validate
```

It now checks skill, agent and command frontmatter (the metadata headers) plus `hooks/hooks.json`, catching YAML parse errors and schema violations.